Kenji leads developer productivity and wants to rank skills by how much Claude usage runs through them. His engineers rarely exceed their seat allowances, so the overage figures are mostly zeros and tell him little.

The `attributed_list_price` field fits this question. It comes from the Claude API's Get Skill Usage endpoint (beta; Claude Enterprise plan; API key with the `read:analytics` scope) and gives the list-price, or rate-card, value of member requests attributed to a skill regardless of how they were funded. Seat-covered usage counts, unlike in `estimated_overage_spend`. Requests are attributed from Claude Code, Cowork and Office Agent.

```
GET /v1/organizations/analytics/skills?date=2026-07-08&order_by=attributed_list_price
```

Ordering by a metric defaults to descending. The value is undiscounted and does not tie to billed spend or the organization's spend reporting, so Kenji should label it as usage value and keep it out of invoice reconciliation.